**Eight ad metrics compared in the ad-manager skill**

The diagnostics reference of the ad-manager skill, part of Anthropic's Small Business plugin, pairs each advertising metric with the question it answers and the caution that goes with it. In the table, CTR is click-through rate and CRM is the business's customer relationship management system.

| Metric | What it answers | Caution |
|---|---|---|
| Spend | What the campaign cost | Tells nothing on its own |
| Impressions | How many times the ad showed | Rewards cheap, worthless audiences |
| Frequency | How many times the average person saw the ad | Above 3-4 in a month, the audience is exhausted |
| CTR | Whether the creative earns attention | A great CTR to a bad landing page still produces nothing |
| Cost per click | The cost of attention | Says nothing about quality |
| Cost per result | The working number | Meaningful only if the result is defined the same way across campaigns |
| Cost per closed job | The number that matters | Needs CRM data and is often unavailable |
| Return on spend | Revenue divided by spend | Only for commerce with reliable purchase tracking |

The last three rows each depend on a condition: a consistent definition of the result, access to CRM data, or reliable purchase tracking.

Claude is also told which figure to put first. Cost per result leads when tracking exists, cost per closed job leads when the CRM can supply it, and impressions never lead.